For base semantics in a Zoom Meeting SDK integration built on Unreal Engine, the place to cross-check behavior is the Meeting SDK Windows/native references. The Unreal wrapper's own documentation is to be read first and treated as mapping docs. Such is the advice of the Meeting SDK Unreal Guide, a file of the partner-built Zoom plugin published in Anthropic's `knowledge-work-plugins` repository.